**Needs approval and Always ask for connector tools in auto mode**

**Needs approval** on a connector tool does not guarantee a prompt in Claude Code's auto mode, the permission mode that hands action review to a classifier model. Claude can use the tool there without asking. **Always ask** is the option that makes Claude check with you first in cloud sessions you start. You set it for the tool in your connector settings at https://claude.ai/customize/connectors, if the option is available.